Each month a subtitle-translation service sends about 10 million input tokens to Claude Fable 5 and gets about 2 million output tokens back. Its developer wants to know whether the newer model would raise that bill.

The per-token rates go down. Claude Fable 5.2 (`claude-fable-5-2`) costs $8 USD per million input tokens and $40 USD per million output tokens, where Claude Fable 5 costs $10 USD and $50 USD. At the same token counts, the month's bill moves from $200 USD ($100 input plus $100 output) to $160 USD ($80 plus $80). Claude Mythos 5.2 has the same $8 and $40 rates, down from $10 and $50 on Claude Mythos 5. The token counts may not stay the same after a model change, so re-baseline cost on real traffic after the switch.